# Worked example: turning one review cycle into a recurring Claude Cowork task

An engineering manager uses Claude Cowork for first-quarter reviews. She builds a folder named `Reviews / 2026-Q1` that holds `eng-career-framework.pdf`, `review-template.md`, `team-roster.md` and last cycle's reviews. After she points Cowork at it, Cowork reads the framework there and saves a draft for each report in the same folder. She also makes the folder a Cowork project, which keeps the framework and her writing voice attached.

She started from `/performance-review`, a skill in the Human Resources plugin, and gave feedback along the way. Since a plugin skill can be adapted, or the finished work saved as a new skill, she types:

```text
Make what we've done in this task so far into a skill, or edit the /performance-review skill with my feedback.
```

From this point the skill applies her standards whenever it runs.

Next she wants the drafts waiting before review season opens. Cowork creates a recurring task when you type `/schedule` or open Scheduled in the sidebar, and she uses the command:

```text
/schedule Every Monday at 9am, if a new quarter folder exists under Reviews, run /performance-review for everyone in team-roster.md and write each draft to Reviews/<quarter>/<name>.md.
```

When a new quarter folder appears, the scheduled task writes an evidence-linked draft for each person on the roster.

Her last step is to share the customized skill with other managers. It now carries her career framework, evidence sources and tone, so they all draft against one ladder and calibration compares like with like.